The "in" and "out" lists of a measured Claude API latency search sort the levers, the changes that might cut latency. In go all levers that fit the workload's shape, any lever the user named, and any newer lever. Each excluded lever gets its own line with the reason beside it. "Not available" is a valid reason only once the lever's fetched documentation page confirms it. A cached availability table alone is not enough, since the eval never gets to correct a skip.